For a conference talk on simplifying systems, a software architect is collecting cases where a company deleted a whole processing stage by changing how it reached its model. ASAPP supplies one. The company, which builds AI customer service for contact centers, once ran a sensitive data redaction pipeline: a process that removed sensitive information before requests crossed the public internet to its initial AI provider and reinserted it into responses. According to Anthropic's case study, ASAPP's search for a more secure solution led it to Claude in Amazon Bedrock, and using Claude there eliminated the need for that pipeline. Nirmal Mukhi, ASAPP's VP of AI Engineering, said that with this setup ASAPP's requests never traverse the public internet and are encrypted end-to-end.